**A reply that arrives with no reasoning**

An alert fires in a hotel concierge bot's monitoring whenever a reply lacks a reasoning section, and the developer has added a retry for those cases.

The retry can go. With adaptive thinking on the Claude API, a response from `claude-opus-5-6` may contain no thinking block at all, because Claude can skip it when the next step is obvious. The first response of a turn may be nothing but a `tool_use` block, which is Claude's request to run a tool. Python SDK code that reads content blocks by type needs no special case:

```python
for block in response.content:
    match block.type:
        case "thinking" if block.thinking:
            print(f"[thinking] {block.thinking}")
        case "tool_use":
            print(f"[tool_use] {block.input}")
        case "text":
            print(f"[text] {block.text}")
```

When thinking is absent, its branch never runs. The response is still appended whole to `messages`, and the tool loop continues as usual.